**Q: Am I right that the Wordpress MCP plugin for Claude ships as three separate pieces?**

Yes. The Wordpress MCP plugin's listing in the Claude marketplace shows three components under "What's included": `wp-admin`, `wp-content` and `wp-woocommerce`. Each has its own job. WordPress site administration belongs to `wp-admin`, while `wp-content` manages WordPress content and `wp-woocommerce` handles WooCommerce store management. All three are described as working through the WordPress MCP Adapter, and each one's description lists the kinds of user requests it is meant for, such as "manage users" for `wp-admin`, "create a post" for `wp-content`, and questions about "orders" for `wp-woocommerce`.